**How to cut an agent's cost with the Claude API skill: caching first, then a search**

This sequence follows what Anthropic did on tau2-bench retail, a set of 114 conversational tasks. The measurements date from September 2026 and used Claude Opus 5 and Claude Sonnet 5, which are earlier than the newest Opus and Sonnet models.

1. **Check whether the conversation is cached.** The benchmark's public harness, as shipped, resends the full conversation uncached on every turn.
2. **Add cache breakpoints.** The skill's `cost-optimize` command produced a configuration with two of them for that harness, the first on the system prompt and the second on the latest message. With Claude Sonnet 5 at default effort, cost per task dropped 72%, from $0.223 to $0.062 USD, in the runs of September 8.
3. **Start `hillclimb` with caching on.** This command tests model, effort and prompt changes against your evaluation. Both of Anthropic's searches ran cached.
4. **Answer its four questions and read the plan.** The command holds all spending until you approve.
5. **Set money aside for the search.** The first search, which began from Claude Opus 5, used $179 USD in evaluation runs plus $228 USD in its own tokens. At 10,000 conversations a month, it lowered the agent's token bill from about $1,350 to about $470 USD.
6. **Allow for an empty result.** The second search began from cached Claude Sonnet 5 at default effort, which passed 79.5% at $0.062 USD. Its floor, the minimum acceptable pass rate, was 78.9%, and its cost gate required a 15% saving. Effort at `low`, two prompt edits, and both together each scored 77.2% and saved 10% to 14%. After about 19 evaluation runs and $120 USD, the search kept no change.